**Managed settings and private plugin marketplaces**

Managed settings let an organization register a private Claude Code plugin marketplace on behalf of its users. A private marketplace is a catalog of plugins kept in a repository that needs credentials to clone. When your organization has registered the marketplace for you this way, you don't add it yourself, so you skip `/plugin marketplace add` in a session and `claude plugin marketplace add` in the shell for that marketplace.